Kofi, a graduate student heading to a conference in Paris, finds a hotel-search add-on on claude.com. He assumes that because it appears on that site, Anthropic has checked how it works and guarantees it.

The listing for the Booking.com plugin corrects this assumption. It says: "Only use plugins from developers you trust." The reason follows in the next sentence. Anthropic does not control which tools developers make available, and it cannot verify that those tools will work as intended or that they won't change.

For Kofi, the decision rests on his own trust in the developer. If he has that trust, he can select "Add to Claude" and ask for a stay near the Eiffel Tower. He should keep in mind that the plugin's one listed tool, `accommodations_search`, comes without Anthropic's verification and might change.